# Troubleshooting: handoffs fail after restarting cma-dispatcher on the direct path

**Applies to:** `cma-dispatcher` (anthropics/anthropic-cli) with `-claim-mode` set to `direct`, where the dispatcher creates each session's Kubernetes Agent Sandbox itself and a pod identifies itself with a per-sandbox nonce.

**Symptom:** Following a dispatcher restart, a session's work item keeps redelivering from the CMA work queue.

**Cause:** Each Sandbox is built from the template, and its fetch container reads a nonce Secret that the Sandbox owns. The dispatcher reuses a Sandbox only while it still holds that nonce. A restarted dispatcher holds none and may not read Secrets back. As long as the old pod exists, the handoff (passing the work item to the pod) fails on purpose, because that pod may be in the middle of a turn.

**What happens once the pod is gone:**

- A Sandbox with neither a recorded handoff nor a stored workspace claim is deleted, and the next handoff recreates it.
- A Sandbox stored with a workspace claim, or past its first collection, is kept and re-armed. The dispatcher suspends it if it is not suspended already, writes a fresh nonce Secret, and points the fetch container at the new Secret.

A Sandbox with a claim survives even with no handoff on record, since its volume may hold a turn's files whose record never landed. The dispatcher learns whether a claim exists from the stored Sandbox, because `-workspace-claim-size` may have been set to `0` after the Sandbox was created.

**Related symptoms:** A pod refused after a re-arm may have been built before the fetch container was pointed at the new Secret; it presents a nonce the dispatcher does not hold. A handoff also fails whenever any read fails while the dispatcher is resolving such a Sandbox.